Per-item sharing raises repeated questions, such as whether a channel should be public or whether an agent may see a given thread, and Anthropic says both humans and agents find these soft boundaries hard to navigate. To remove that decision fatigue, widen access and cut confusion over sharing, Anthropic lets context reach every human and AI teammate inside a few limits drawn around whole Slack workspaces, meeting transcripts and doc libraries. Its article "Building effective human-agent teams" calls these clearly defined, workspace-level limits security boundaries.